**Decision Guide: How Claude Handles an Incoming Investor Relations Task**

Anthropic's guide "The AI investment firm" describes several investor relations workflows, each with its own inputs and its own template. The questions below sort an incoming task into the workflow the guide describes for it.

**Is it a due-diligence questionnaire or a request for proposal?** Claude works from a governed answer bank. It writes each answer into the template of the allocator, the investor asking the questions, relying on approved language and earlier responses and attaching a source citation to each answer.

**Does one of the questions lack an approved answer?** That question is routed to subject-matter experts.

**Is the question about the firm's own AI governance?** The path does not change. The guide says Claude treats such questions like the rest of the questionnaire, so approved and cited language is used where available and the experts receive anything it does not cover.

**Is an investor asking for exposure cuts, look-through data or a capital-account report?** Claude prepares the output from systems of record and formats it in the investor's template.

**Do existing slides need updating?** Claude can refresh them directly from the Excel pack while keeping them in the existing template.

The template used depends on the task. Questionnaire answers go into the allocator's template, data requests into the investor's, and refreshed slides stay in the template the firm already has.